**"Allow Claude to work in channels with guests" setting**

"Allow Claude to work in channels with guests" is a setting found in Claude Tag settings under **Advanced**, and a claude.ai organization owner can change it. It lets Claude respond in Slack channels that include guest accounts, where Claude is restricted by default. The owner chooses between replies that use only the channel's own setup and replies with full access. The setting restores replies, not workspace search: Claude can't search the workspace from a channel that includes guests, even when it's allowed to respond there.